**Question:** I manage a handful of client onboardings and mostly want to know what's been happening and who's responsible. What does the Valuecase App give Claude for that?

**Answer:** The Valuecase App, which connects Claude to a Valuecase workspace of digital sales rooms and onboarding spaces, names five tools on its Claude marketplace listing for activity and people in a space:

```
list_space_action_plans
list_space_form_submissions
list_space_comments
create_space_comment
list_space_owners
```

Four of them are listing tools, covering action plans, form submissions, comments, and owners. The remaining one, `create_space_comment`, creates a comment, as its name indicates. For your question about responsibility, `list_space_owners` is the tool whose name points to a space's owners.